**Q: I want every case where Claude Code's sandbox proxy refused network access. Is filtering safety events on `"sandbox_network"` enough?**

No, that filter misses some. On the OpenTelemetry event `claude_code.safety_event`, `"sandbox_network"` means the call ran and the sandbox's network proxy refused a connection or request. `"sandbox_other"` is the same, except that no refused target reads as a host name or IP address. Both give their detail in `sandbox_violation_count`.

To find proxy refusals under any `category`, filter for a `sandbox_violation_count` that is present and isn't `"0"`. The value is a string from `"0"` to `"20"`, counted for a sandboxed command that finished in the foreground.

This works on events from Claude Code v2.1.307 through v2.1.311; v2.1.312 and later don't send the event.